**Q: I'm fairly new to Claude Code. Is there some way to have my own script run when somebody edits the settings while a session is open?**

The hook event for that is `ConfigChange`. A hook is a handler, such as a shell command, that Claude Code runs automatically at a given point, and `ConfigChange` runs when a configuration file changes during a session.

It serves two purposes. You can audit the change, for example by logging it, or you can block the reload that Claude Code would perform afterward. Blocking has one exception: changes from the `policy_settings` source, meaning `managed-settings.json` or a file in `managed-settings.d/`, can't be blocked. Some changes also skip the hook entirely, such as server-managed settings updates.